**What's the neatest way in Rust to match just the Managed Agents tool calls that are waiting for approval?**

Use a match guard on `evaluated_permission`. In the Claude Managed Agents beta, a paused call has the value `Ask`, and `AgentToolUse` events that fail the guard drop through to the wildcard arm.

```rust
use anthropic::types::beta::sessions::events::{
    BetaManagedAgentsAgentEvaluatedPermission as Permission,
    BetaManagedAgentsStreamSessionEvents as Event,
};

match event {
    Event::AgentToolUse(call) if call.evaluated_permission == Some(Permission::Ask) => {
        confirm(&call.id, approve(&call.name, &call.input)).await?;
    }
    _ => {}
}
```

Both helpers are yours to write. `confirm` sends a `user_tool_confirmation` event with the decision. `approve` receives the tool's name and its `serde_json::Value` input, then asks a person or applies your own rule. Deny when nobody is watching the run, and never allow every paused call.